# In-memory handling of exported Messages API trace content

When the Claude API exports prompts and responses for a Messages API request from an organization with zero data retention, that content lives only in memory until it has been delivered to the OpenTelemetry destination. Such an organization can therefore still choose the Full content mode, which puts prompt and response text into spans. Tracing Claude Managed Agents with OpenTelemetry leaves that product's retention as it was, and Managed Agents is not eligible for zero data retention.